The `gcloud services enable` command can fail to find the Marketplace service while you set up Claude Models on Google Cloud (Anthropic managed), the Anthropic-run Claude API for Google Cloud projects.

```bash
gcloud services enable claude.googleapis.com \
  anthropic-managed-claude.cloudpartnerservices.goog \
  --project=my-project-id
```

If `anthropic-managed-claude.cloudpartnerservices.goog` can't be found, there are two remedies. Run the command as the account that completed the Marketplace purchase, or contact your Anthropic account representative.